The knowledge layer of TreppMCP, Trepp's connector on the Claude marketplace, supplies Trepp's research, market commentary and methodology. Trepp calls this material "the context behind the numbers." The company gives two purposes for it: an AI can interpret data the way the market does, and it can point back to Trepp's published perspective.